**Q: `auto` vs `tool` vs `any`: what's the difference?**

These are the three types of the `tool_choice` parameter in Claude tool use, as laid out in the Claude Cookbook "Tool choice" notebook (published May 15, 2024).

- `auto`: Claude decides whether to call any of the provided tools, so it may answer without one.
- `tool`: Claude is forced to always use one particular tool.
- `any`: Claude must use one of the provided tools, but no particular tool is forced.

Both `tool` and `any` count as forced tool choice, and model support differs. Claude Haiku 5.5 (`claude-haiku-5-5`) accepts them, whereas Claude Opus 5.5, Claude Sonnet 5.5 and Claude Fable 5.1 reject them with a 400 error.